**Documentation and setup behind the MCP six-month release process**

Putting the Model Context Protocol (MCP) release calendar into practice is a matter of contributor documentation and operational setup. Guidance for SEPs and Working Groups needs revising, release-cycle documentation and a first calendar with review meetings and exact UTC deadlines need publishing, and a release checklist must go out. The public review queue at voting.modelcontextprotocol.io/p/seps and the SDK readiness summary both need assigned maintainers, and the initial release-manager appointments must be recorded. Completing this work is the condition for SEP-3398, accepted 2026-10-14, to reach Final status.